**Quick check on `/v1/environments` and `/v1/agents` in Claude Managed Agents: same retention and HIPAA status as `/v1/sessions`, or different?**

The same. The Managed Agents data handling rules apply to all three endpoints:

```
/v1/agents
/v1/sessions
/v1/environments
```

For each of them, the HIPAA status is not eligible, which holds across all Managed Agents sub-features. The zero data retention (ZDR) status is also not eligible, with one exception for self-hosted Managed Agents under Legacy ZDR. Sessions are stateful resources whose transcripts persist until you delete them. Managed Agents is in beta, with the required header `managed-agents-2026-04-01`, on the Claude API, Claude Platform on AWS, and Claude Models on Google Cloud (Anthropic managed).